Logging in with `cma-server-admin login` is not a developer's last step toward using the `ant` CLI with a self-hosted Claude Managed Agents server, because the CLI also has to be aimed at that server. The developer reserves one terminal for the server and exports the login URL in it, repeating the export whenever a new terminal is opened. For a login made against `https://cma.example.com`, the variable `ANTHROPIC_BASE_URL` is set as follows:

```bash
export ANTHROPIC_BASE_URL=https://cma.example.com
```